**We've got several installs behind one Claude Enterprise MCP tunnel, some Helm and some Compose. What has to change in the teardown commands from one install to the next?**

Three things: the cluster context, the name, and the directory. Use each install's own values both when you stop the tunnel stack and when you delete its credentials.

The Helm commands are written for `values.yaml` and the name `mcp-tunnel`. If an install was given another install name, put that name wherever `mcp-tunnel` appears in that install's steps and commands, and keep substituting it when you follow a link to another page of instructions. For Docker Compose, change into that install's deployment directory before running anything. These are the defaults unless a particular step tells you otherwise.